SEP-1730, the Model Context Protocol (MCP) proposal created on 2025-10-29, names three SDK tiers. Tier 1, "fully supported", covers SDKs that provide a full protocol implementation and are well supported. Tier 2, "commitment to be fully supported", covers established implementations that are actively working toward full protocol support. Tier 3, "Experimental", covers early-stage or specialized SDKs exploring the protocol space. These definitions are the design as accepted when the proposal reached Final status.